An empty user profile ID, 28-day transcripts and 2555-day review files are what you get when you leave the optional inputs alone in the Enterprise Frontier Safeguards (EFS) S3 setup for Claude Platform. Those defaults belong to `user_profile_id`, `transcripts_expiry_days` and `review_expiry_days` in `customer-bucket-setup.tf`. The remaining three Terraform variables, `bucket_name`, `organization_id` and `region`, come without defaults and need a value. Get the deployable file from the Claude Console. The version shown in Anthropic's documentation must not be applied, because it uses the placeholder `o-xxxxxxxxxx` for Anthropic's AWS organization ID.